**How work reaches a self-hosted sandbox on the Claude API**

A self-hosted sandbox environment on the Claude API has a queue of work items. Two events put an item in that queue: a session is created, or a session that has been dormant for a long time receives a new message. A process called the environment worker polls the queue and executes the work it receives in a self-hosted sandbox.

The worker's request for work goes to the beta Poll for Work endpoint:

```
GET /v1/environments/{environment_id}/work/poll
```

Its one path parameter, `environment_id`, is a string that names the environment whose queue is being polled. The endpoint supports long polling, which means that a request can wait for work to arrive before it returns. The wait is set with the optional `block_ms` query parameter, which must be 1 to 999 milliseconds. Without `block_ms`, the call is non-blocking and comes back immediately if the queue has nothing available.

What the endpoint returns is a `BetaSelfHostedWork` object. This is the work resource, and each one stands for a unit of work in a self-hosted environment.

Developers do not need to send this request themselves. The SDKs and the CLI provide a pre-built environment worker, and that worker calls Poll for Work and the other environment work endpoints automatically when it orchestrates sessions with self-hosted sandbox environments. The endpoints are documented as a reference to what the pre-built worker calls, and running a self-hosted environment does not require invoking them directly.